A tester at a construction firm holds a bank reconciliation with initials in the corner. She is tempted to mark it as passed, but she wonders whether initials are all she should check.

Initials answer one of five questions. The audit-support skill in Anthropic's finance plugin lists five key attributes to test for a manual control, which is a control performed by people using judgment.

She asks whether the right person, with proper authority, performed the control. She asks whether it was performed timely, within the required timeframe. She looks for evidence of the review, such as a signature, initials, an email or a system log. She considers whether the reviewer had sufficient information to perform an effective review. Last, she checks whether exceptions were identified and appropriately addressed. The initials satisfy the evidence attribute, and the other four still need testing before qualified financial professionals review her workpaper.